**Do I have to update spend limits by hand when people change teams?**

*I'm new to administering Claude Enterprise. Someone just moved from our Support group to our Engineering group, and each group has its own monthly spend limit. Is there something I need to reassign?*

No, group spend limits follow membership automatically. As soon as a user's group membership changes, they inherit the limit of a group they joined and lose the limit of a group they left. Once your colleague is out of Support and in Engineering, the Engineering limit is the group limit they carry. This applies only to Claude Enterprise organizations on usage-based billing. One exception to remember: if that person has an individual limit, it always overrides any group limit.